**Q: Thread filter needed: hide everything spawned by workflow runs, keep normal delegations. Which field? Claude Managed Agents.**

Use `workflow_run_id`. A thread created for a dynamic workflow run carries that run's ID, and so does the `session.thread_created` event announcing it. On every other thread, and on its creation event, the value is `null`. In Python, with threads parsed as dicts:

```python
non_run = [t for t in threads if t["workflow_run_id"] is None]
```

Don't filter on `agent`. When a run's thread uses an agent listed in `workflows.predefined_agents`, its `agent` field is that agent's snapshot, just as on a thread that the coordinator delegated to a roster agent. For that pair, `workflow_run_id` is the only difference. Managed Agents is in beta under the `managed-agents-2026-04-01` header.